Before a demo, a tech lead named Ingrid inspects raw responses from her team's new health data server. The bodies look right, but she wants a short list of the headers and version details that should accompany them.

The implementation checklist in the fhir-developer skill, part of Anthropic's Claude for Healthcare plugin, opens with four such items for a FHIR server:

1. Set `Content-Type: application/fhir+json` on all responses.
2. Return `meta.versionId` and `meta.lastUpdated` on resources.
3. Return a `Location` header on create, such as `/Patient/{id}`, together with 201 Created.
4. Return an `ETag` header of the form `W/"{versionId}"`.

The skill also counts a forgotten `Content-Type` header and a missing `Location` header among its common mistakes. Ingrid creates a test patient, confirms the three headers, and checks the two `meta` fields in the returned resource.